**Q: My client shows `zoom-mcp:recordings_list`, but I expected `recordings_list`. I assume the prefix is just the client's labeling and the plain name is the real one?**

That's right. The `zoom-mcp` skill in the partner-built Zoom plugin for Claude (anthropics/knowledge-work-plugins) notes that some MCP clients namespace server tools in their UI, and `zoom-mcp:recordings_list` is its own example of that. The skill says to treat the raw tool names as authoritative.

The current tool names it lists for the main Zoom MCP server are:

- `get_meeting_assets`
- `search_meetings`
- `get_recording_resource`
- `recordings_list`

So a prefixed entry in your interface refers to the same tool as the unprefixed name, and the four raw names are the ones to go by.